A shift in risk appetite, or the arrival of new outside counsel, should be recorded once at the house level and not patched into individual matters. That is the advice in the README of the Litigation Counsel Plugin (litigation-legal) in Anthropic's claude-for-legal repository. The place to record such a change is the practice profile, which all of the plugin's skills consult before anything else. Its location is `~/.claude/plugins/config/claude-for-legal/litigation-legal/CLAUDE.md`.